An error that lands one turn late puzzles the developer of a grant-writing assistant. The app runs on Claude Fable 5.1 with `prefix_mismatch_behavior` set to `"error"`. During an outage it moved to an older model and also changed its system prompt. That request succeeded, and the complaint appeared only when traffic returned to Claude Fable 5.1.

This timing is how preserved thinking reports an edit made together with a downgrade: the edit is reported only on the next Claude Fable 5.1 turn. As of 2026-09-03, a downgrade combined with an edit returned 200 in both `"error"` and `"drop_block"` modes, and blocks the current model could not read were dropped rather than rejected.

A clean response from the older model therefore proves nothing about the history. When debugging, the developer should trace back to the downgrade and find the prompt, tool or thinking change made there.